A warehouse analyst processes packing slips as PDFs, and the order details always appear in the same area of the first page. She needs to find out where the text sits and then read only that area. The Python library pdfplumber supports both steps, as the pdf skill's REFERENCE.md in Anthropic's anthropics/skills repository shows.

The attribute `page.chars` gives every character on a page, each with its `text` and coordinates such as `x0` and `y0`. The method `page.within_bbox` takes a bounding box, a rectangle given as (left, top, right, bottom), and chaining `.extract_text()` returns only the text inside it.

```python
import pdfplumber

with pdfplumber.open("document.pdf") as pdf:
    page = pdf.pages[0]

    chars = page.chars
    for char in chars[:10]:  # First 10 characters
        print(f"Char: '{char['text']}' at x:{char['x0']:.1f} y:{char['y0']:.1f}")

    bbox_text = page.within_bbox((100, 100, 400, 200)).extract_text()
```

She replaces `(100, 100, 400, 200)` with the area on her slips.